Marta runs a small bakery and asked Claude for a web page to take cake orders. The page worked, but it looked like a hundred other sites she had seen. She wondered whether Claude simply knows little about design.

The Claude Cookbook guide "Prompting for frontend aesthetics", published on October 21, 2025, explains it differently. It describes Claude in general, and its example code calls `claude-sonnet-5-5`. According to the guide, Claude can generate high-quality frontends (the visible, interactive part of a site) and has strong knowledge of design principles, typography and color theory. Without guidance, however, it tends toward generic, conservative designs and defaults to safe choices unless explicitly encouraged otherwise.

Marta's fix is in the prompt. She can direct Claude's attention to fonts, color, motion and backgrounds, suggest inspirations, and tell it outright to avoid generic choices.